**`ANTHROPIC_API_KEY` and `FakeClient` in `shopping_agent_runtime`**

`ANTHROPIC_API_KEY` is the environment variable that the default client of `shopping_agent_runtime` reads; a token and base URL from the environment are the alternative. The package is the Messages API turn loop of the shopping agent in anthropics/commerce-agents. Its tests run without any credentials, since they script the model with `commerce_common.testing.FakeClient`.

```bash
pytest shopping-agent/runtime-messages-api/tests
```